Before targeted diagnostics run, an app using the Zoom Probe SDK deals with media permissions and devices. It asks for audio and video permission with one call:

```js
requestMediaDevicePermission({ audio: true, video: true })
```

It requests the media devices with another:

```js
requestMediaDevices()
```

Together these make up step two, "Permissions and devices", of the lifecycle workflow in the probe-sdk skill of the partner-built Zoom plugin for Claude.